**Q: I've just started managing our Anthropic organization with Terraform. Is there a way to look up one of our plugin marketplaces from a configuration, and what do I have to supply?**

Yes. The Anthropic Terraform provider, whose source address is `anthropics/anthropic`, includes a data source named `anthropic_beta_plugin_marketplace` that reads a single plugin marketplace. The only required argument is `marketplace_id`, a string holding the marketplace's ID, which is prefixed `marketplace_`.

```hcl
data "anthropic_beta_plugin_marketplace" "example" {
  marketplace_id = "marketplace_..." # replace with the marketplace's ID
}
```

The provider is in public beta, and Anthropic warns that there may be breaking changes that require updates to your configuration. `anthropics/anthropic` is the only official source address. A provider installed from any other address could read your Anthropic credentials.